# Listing service accounts in a Claude API organization

The Claude API's beta organization API includes an endpoint called List Service Accounts. Its route is `GET /v1/organizations/service_accounts`, and it returns the service accounts that belong to the caller's organization.

Access depends on the kind of credential. The endpoint needs an OAuth access token that carries the `org:admin` scope. Such a token comes from one of two places: running `ant auth login --scope org:admin`, or a workload identity federation (WIF) rule. Admin API keys are not accepted by this endpoint, so an administrator who holds only an Admin API key has to obtain a scoped OAuth token before calling it.

A successful response is an object with two members. The first, `data`, is an array of `BetaServiceAccount` objects, one per service account on the current page. The second, `next_page`, is either a string or null. A string is an opaque cursor that leads to the next page, and null signals that no more results remain.

The entries in `data` are sorted by creation time, with the newest first. A service account created a minute ago therefore sits ahead of one created last year, and older accounts turn up on later pages when the list is longer than one page.